Two airlines build similar rebooking chatbots on the Claude API. During a snowstorm, the first logs a number of "server overloaded" errors, and its engineer wonders why a contact at the second airline reports fewer.

One possible reason is the service tier. The first airline is on the Standard tier, the default for all API requests, where the API prioritizes each request alongside all other requests with best-effort availability. If the second holds a Priority Tier commitment, its requests in that tier are prioritized over all others, which helps minimize "server overloaded" errors even during peak times.

The first airline cannot simply switch over. Priority Tier requires an existing capacity commitment, those commitments are no longer available for purchase, and service tiers are legacy. Organizations needing guaranteed capacity are directed to sales at https://claude.com/contact-sales.